**Q: How does deal-team-summary know which matter I'm working on, and could it pull in files from a different one?**

The deal-team-summary skill in Anthropic's corporate-legal plugin (anthropics/claude-for-legal) checks `## Matter workspaces` in the practice-level `CLAUDE.md`. If `Enabled` is `✗`, the default for in-house users, it uses practice-level context. If workspaces are enabled and no matter is active, it asks which matter applies. You can say `practice-level` or run:

```
/corporate-legal:matter-workspace switch <slug>
```

It loads the active matter's `matter.md` for context and overrides, and writes outputs to the matter folder:

```
~/.claude/plugins/config/claude-for-legal/corporate-legal/matters/<matter-slug>/
```

The skill instructs Claude never to read another matter's files unless `Cross-matter context` is `on`.